Two engineers building an escape-room puzzle generator disagree. One wants to hand off the choice of backup model for declined prompts, and the other insists on capping the backup's output length.

Server-side fallback (beta, Claude API) offers both styles through the `fallbacks` field. With `"default"`, the category of the refusal picks a single model, following routing that Anthropic sets for each model and can change. There is no entry in which to put settings. A list names up to three models, runs them in order, and lets each carry its own settings, so the length cap calls for a list:

```json
{ "fallbacks": [{ "model": "<permitted fallback model>", "max_tokens": 800 }] }
```

The beta matters too. Lists work under `server-side-fallback-2026-07-01` and `server-side-fallback-2026-06-01`, but `"default"` under the 2026-06-01 beta returns a 400 error.